**User-defined tools in Claude Managed Agents**

User-defined tools, called custom tools in Claude Managed Agents (beta), cover operations that your own application carries out. You specify which operations are available and what each one returns. Claude then determines when to call them and how. The arrangement is analogous to user-defined client tools in the Messages API. Custom tools differ from the built-in toolset (`bash`, `read`, `web_search` and the rest), which Claude uses autonomously within a session: a custom tool is run separately by your application, and Claude continues the task with the result.